**I'm new to the Zoom plugin for Claude and I learn best from samples. What would a routing result look like if my question mentioned embedding a meeting, the REST API and webhooks all at once?**

The `zoom-general` routing reference in the partner-built Zoom plugin (anthropics/knowledge-work-plugins) includes an illustrative sample for that combination. With meeting-embed, REST API and webhook signals detected, the sample makes `zoom-meeting-sdk` the primary skill and chains `zoom-oauth`, `zoom-rest-api` and `zoom-webhooks` after it. Confidence is 0.9, and `needsClarification` is empty, so no follow-up question is asked. An excerpt of the sample:

```json
{
  "primarySkill": "zoom-meeting-sdk",
  "chainedSkills": ["zoom-oauth", "zoom-rest-api", "zoom-webhooks"],
  "confidence": 0.9,
  "needsClarification": []
}
```

Read it as an example of the output's format. The full sample also carries `rationale` and `warnings` arrays.